**When to stop reading a Managed Agents stream**

A client looping over a Claude Managed Agents session stream has to tell an idle that ends its loop from one that does not. Only `requires_action` means carry on; every other idle is the point to break out. Sessions created with `async_tools={"type": "enabled"}` follow the same test, even though their tool calls are answered on arrival rather than at an idle. The rule is called the idle-break gate.